Claude-issued auth, the beta identity source in Enterprise-managed auth for Claude connectors (Team and Enterprise plans), signs in current members of the Claude organization. Removing someone from the organization stops Claude from signing that person in to the connector. The admin should remove them from the connected service as well. Existing sessions end only when the connector's access token expires or is revoked.